**Q: Claude Code's `/rewind` skipped a few files and mentioned links. I'm on a Mac, and honestly I don't know whether this project has any. Is there a quick way to check?**

Two `find` commands cover it on macOS or Linux. The first lists symlinks:

```bash
find . -type l
```

The second lists hard-linked files:

```bash
find . -type f -links +1
```

Compare the results with the paths from the `Restored the code, but skipped N files` warning. A `/rewind` code restore skips a tracked path that is or became a link instead of writing or deleting through it. Links are only one possible reason for a skip, so an empty result points to another cause, such as a directory that changed since the checkpoint.